A ZAK token, short for Zoom Access Key, is a short-lived credential proving that a bot or app is authenticated as a specific Zoom user. It is generated through the Zoom REST API. Its TTL (time to live) is configurable and typically runs 1-2 hours, according to the bot authentication reference in the Zoom plugin for Claude.